For using Tools and QueryEngine Tools through an agent in the LlamaIndex data framework, the Claude Cookbooks point developers to `ReActAgent`. One of the cookbooks for building LLM applications with Anthropic and LlamaIndex is written to help with that class. It is found in the GitHub repository `anthropics/claude-cookbooks`, inside `third_party/LlamaIndex`, and the notebook file is named `ReAct_Agent.ipynb`.